Knowing which Slack channel or workspace a Claude Tag Bundle is attached to doesn't give you the identifier of that attachment. The attachment, called a Bundle target, has an opaque ID of its own that never equals the Slack one. Any request for it takes a pair, the target ID and the Bundle ID, since the second isn't stored on the target. This is the behavior of the beta Claude Tag API, available only to Claude Enterprise organizations.